Prompt caching began as a beta in the Claude API on August 14, 2024. The feature let developers cache prompts and reuse them, and Anthropic's release note said this could reduce latency by up to 80 percent and costs by up to 90 percent. Both numbers were upper bounds reported at that release. The price of a cache read differs by model, so no single figure holds for every model.